**A waiting tool call in a session that never goes idle**

Suppose a Claude Managed Agents client holds its tool results until the session stops, yet the status keeps reading `running` and a call goes unanswered. Async tools explain this: they let the agent continue while calls are open, and the session keeps its `running` status whenever something else can still proceed. The client's trigger has to be the arrival of the tool-use event itself, because the `session.status_idle` event, or the `session.status_idled` webhook, may not be sent at all for that call.